At an amateur observatory, a laptop follows the observing-log agent through the night. Clouds roll in, nothing happens for a quarter of an hour, and the live feed disconnects. The developer suspects the hilltop Wi-Fi, but the self-hosted Claude Managed Agents server closed the connection on purpose.

The live feed is a client's event stream. `limits.event_stream_idle_timeout` (`CMA_LIMITS__EVENT_STREAM_IDLE_TIMEOUT`) sets how long such a stream can go without an event before the server closes it, and the default is `10m`. To ride out longer cloudy spells, set a larger value such as `45m` in the server's YAML settings file and restart the server.

The value must be greater than zero, so `0` can't be used to switch the timeout off. Don't confuse it with `limits.stream_idle_timeout`, which concerns a model call's response rather than a client's stream.